"Check your setup" is a procedure in the Enterprise Frontier Safeguards (EFS) setup guide for Claude Platform. A platform follows it when another workspace already sends data to the platform's bucket, in place of watching for new objects under `slab/` or `safeguards-data/slab/`. A second case also skips the new-object check: for a customer who holds their own bucket, the platform uses the check for a linked workspace.